The Titan Email plugin, which connects Claude to a Titan business email account, lists ten tools for searching and reading mail. Two are search tools, `searchMsgs` and `searchThreads`. The remaining eight have names beginning with "get": `getMsgBody`, `getThreads`, `getThreadMsgs`, `getFolders`, `getFolderMsgs`, `getLabels`, `getLabelMsgs` and `getLabelThreads`. They appear in the Tools list of the plugin's Claude marketplace listing.